Before adding automatic summarization to a Claude agent, a developer should look at where the work breaks cleanly: the end of an item, the close of a phase, or the completion of several support tickets. The Claude Cookbook tutorial published November 24, 2025 calls these natural compaction points and puts finding them at the start of its steps for adopting SDK-based context compaction, the `compaction_control` feature of the Claude Agent Python SDK. The SDK route is useful with older models, whereas Opus 4.6 should use server-side compaction.